`exam-forecast` is a skill in the Law Student plugin in the Claude marketplace. It analyzes past exams from the same professor to surface patterns and then forecasts likely emphases. The listing names four kinds of pattern: subject weighting, recurring issue-spot traps, favored hypo types (the kinds of hypothetical that the professor tends to use) and policy-vs-doctrine mix.